**403 with `permission_error` from Claude Platform on AWS, and the text points at `sts:GetWebIdentityToken`. Which identity do I fix, and with what?**

Fix the IAM principal that the error message names, and grant it two actions: `sts:GetWebIdentityToken` and `sts:TagGetWebIdentityToken`. Both are actions of STS, the AWS Security Token Service. The remedy is the same whichever of the two appears in the 403, so don't stop at the one in your message. Calling Claude Platform on AWS requires both STS actions, in addition to `aws-external-anthropic:CreateInference` on your workspace. Read the principal from the error before editing a policy, so that the grant lands on the identity that was denied.